# Reference: Auto mode safety check messages in Claude Desktop

In Auto mode, Claude Desktop has a safety check review Claude's actions and block those it judges risky. On third-party (3P) deployments that use an LLM gateway, sessions by default request this review from the model provider behind the gateway. Each of those requests describes the session to both the gateway and the provider, including details such as folder paths and a user name.

Claude Code also has a built-in safety check, and three messages report its status.

| Message | Can work continue? | Action |
|---|---|---|
| **Auto mode switched to its built-in safety check for this session** | Yes | If Code shows it on a card, select **Continue**; the turn waits until then. |
| A message with an end date for the built-in safety check | Yes | The administrator must prepare the organization's gateway and devices before the check ends. |
| **Auto mode can't check actions in this session** | With manual approval in Code | Read each action, then select **Allow once** or **Deny**. |

The third message means that the built-in check has ended. Code now asks the user about the actions that the check formerly reviewed, and no safety check has looked at them. Selecting **Deny** ends the turn.

Approval prompts do not appear everywhere. In a task, in a scheduled task, and wherever Auto mode block rules are set, Claude Desktop refuses these actions without asking.

Users who see any of the three messages should pass them to whoever manages Claude Desktop or the gateway.